# Model settings compared: the knowledge-wiki quickstart

The knowledge-wiki quickstart in anthropics/claude-quickstarts uses several agents on Claude Managed Agents to build a wiki from a document corpus and answer questions from it. Its defaults divide those agents between two models. The agents that read (extractors, resolver, analyzers, organizer and analysts) run on `claude-haiku-5-5`. The lead agent, which writes the workflow, runs on `claude-sonnet-5-5`, and so does the raw-documents baseline, the comparison that works from the documents themselves with no wiki.

Environment variables change these choices. `COOKBOOK_MODEL` is the broad setting and applies to every stage. Five narrower variables override one stage each:

| Variable | What it covers | Default model |
|---|---|---|
| `COOKBOOK_BUILD_MODEL` | extractors, resolver | `claude-haiku-5-5` |
| `COOKBOOK_CONSOLIDATE_MODEL` | analyzers, organizer | `claude-haiku-5-5` |
| `COOKBOOK_QUERY_MODEL` | analysts | `claude-haiku-5-5` |
| `COOKBOOK_LEAD_MODEL` | the lead agent | `claude-sonnet-5-5` |
| `COOKBOOK_BASELINE_MODEL` | the baseline in the notebook's "What it costs" section | `claude-sonnet-5-5` |

The stages do not weigh equally on the bill. The extractors and the analyzers read the whole corpus, and together they are most of the cost. The extractors fall under `COOKBOOK_BUILD_MODEL` and the analyzers under `COOKBOOK_CONSOLIDATE_MODEL`, so those two variables, along with `COOKBOOK_MODEL`, choose the model for the most expensive agents. `COOKBOOK_QUERY_MODEL`, `COOKBOOK_LEAD_MODEL` and `COOKBOOK_BASELINE_MODEL` leave those agents' model unchanged.